A life scientist who has no background in AI and wants to learn to work with Claude has a course aimed at that situation. Whether the person's research happens at the bench, in computational analysis or in clinical work, they fall within the intended audience, and prior AI experience is not needed. On Claude Academy, this course is called "AI Fluency for Scientists" and is in beta.